**Exercise: put the steps in order for connecting Claude to a remote MCP server**

A remote MCP server provides access to services and tools over the MCP protocol, and developers connect Claude to one through the Anthropic MCP connector API. Amara needs a server for a service that does not appear among the examples Anthropic shows for Claude Platform. Her notes are shuffled. Arrange them before reading the answer.

- **A.** Follow the connection instructions.
- **B.** Confirm that I have the authentication credentials.
- **C.** Look for a server that covers the service.
- **D.** Read the documentation for the server I picked.

**Answer: C, D, B, A.**

*C opens the sequence* because Amara has no server yet. Hundreds more MCP servers than Anthropic's examples can be found on GitHub in modelcontextprotocol/servers (https://github.com/modelcontextprotocol/servers).

*D is step one of the connection procedure.* With a server chosen, she reviews the documentation for that specific server.

*B is step two.* She makes sure she holds the necessary authentication credentials before she moves on to the instructions.

*A is step three, the last.* She follows the connection instructions for that server.

**Follow-up question.** Who writes the instructions in A? The company providing the server does, and they are specific to that server.

**Second follow-up.** What is missing from Amara's notes? She should connect only to a server she trusts, and she should review its security practices and terms at some point before carrying out A.